Pair-programming sessions in one editor plugin run all afternoon. Users report that a tricky concurrency question gets careful treatment from Claude Opus 5.6 early in a session, but a similar question asked hours later gets a quick reply.

This matches how adaptive thinking works. Claude determines for each request whether to think and how much, and thinking per request tends to drop as a conversation grows longer. The remedy is to steer the late, hard turn from the prompt. The plugin can offer a "dig deeper" button that ends that one user message with a fixed sentence:

```text
Why does this lock ordering deadlock under load? Please think hard before responding.
```

Only that turn is steered, and the cached prompt stays as it is. Reading `usage.output_tokens_details.thinking_tokens` in the Messages API response shows whether the sentence had an effect.